With telemetry turned off, Gabriel uses Claude Code on the Claude API, and long file writes used to show nothing while being written. His contractor, who works through Microsoft Foundry, saw no progress during long edits either.

Claude Code 2.1.361 (January 6, 2027) improved both setups. On the Claude API, long tool calls stream as they're written even where feature flags don't load, such as with telemetry off. On Microsoft Foundry, long file writes, edits and commands show progress as Claude writes them. Neither person has to switch anything on.

One environment variable opts out in both cases:

```bash
export CLAUDE_CODE_ENABLE_FINE_GRAINED_TOOL_STREAMING=0
```